**Q: I came across the Tomba plugin in the Claude marketplace, and the tagline only talks about email. I'm guessing it can't do anything with phone numbers. Is that right?**

No, phone numbers are covered too. The tagline of the Tomba MCP Server does call it an "MCP server for Tomba email finder and verification API," but the fuller description in its Claude marketplace listing is broader. According to that listing, the server integrates with the Tomba.io API to provide tools for three kinds of work: finding and verifying email addresses, enriching contact information, and discovering phone numbers. The listed tools reflect this range. Alongside `email_finder`, `email_verifier` and `email_enrichment`, the Tomba MCP Server includes `phone_finder` and `phone_validator`.